To print the workspace ID behind a Claude Messages API call in Python, the code needs the HTTP headers of the response. The environment variable `ANTHROPIC_API_KEY` should hold a key whose scope is one workspace, not an Admin API key. With that in place, the Python SDK gives access to the headers through `with_raw_response`, and the value sits under `anthropic-workspace-id`:

```python
client = anthropic.Anthropic()

response = client.messages.with_raw_response.create(
    model="claude-opus-5-6",
    max_tokens=1024,
    messages=[{"role": "user", "content": "Hello, Claude"}],
)
workspace_id = response.headers.get("anthropic-workspace-id")
print(f"Workspace ID: {workspace_id}")
```

The printed line has the form `Workspace ID: wrkspc_01JwQvzr7rXLA5AGx3HKfFUJ`.